At a climbing gym's membership portal, the front-end and back-end developers are splitting up a ticket titled "let members log in with their Claude account" and need to know who handles what.

Sign in with Claude, a Beta Service that can change, divides the work between the browser and the server. The browser carries the first half: the member clicks the button, follows the back end's redirect, signs in and approves the app at `auth.claude.com`, and then delivers a callback to the back end. That callback contains a one-time code, `state` (a random value the back end stored earlier) and `iss` (the sign-in's issuer).

The rest belongs to the back end. It checks `state` and `iss`, sends the code and the PKCE code verifier (a secret it created at the click) to `auth.claude.com`, receives an ID token in reply, validates it, and creates or links the member's account.